Sofia's research agent fetches pages from unknown websites, and once it has read them she wants it to be allowed to do less. Her workaround closes the query and starts a new one with tighter rules.

In the TypeScript Agent SDK, the `Query` method `applyFlagSettings(settings)` changes settings on a running session without restarting the query. `setModel()` and `setPermissionMode()` are dedicated setters for two keys, while `applyFlagSettings()` is the general form that accepts any subset of the settings keys. Tightening `permissions` after the agent reads untrusted input is a typical use.

```typescript
const q = query({ prompt: messageStream });
await q.applyFlagSettings({ permissions: stricterPermissions });
```

`stricterPermissions` stands for her own settings object, and its rules apply on the next turn. Only some keys take effect mid-session. The method is only available in streaming input mode and is TypeScript-only, since the Python SDK exposes no equivalent.